Consumer plans and several business products produce no audit record of human views by Anthropic staff. Claude Free, Pro, Max and Ultra are ineligible as consumer plans. Content from Claude for Work, from Claude for Enterprise seats on claude.ai, or from prompt testing in the Claude Console Playground is uncovered as well. None of these surfaces generates the `anthropic_access` events that Claude Platform's Access Transparency delivers through the Compliance API.